If a deposition witness is hostile or contradicts, counsel needs material ready for a confrontation. Earlier inconsistent statements serve this purpose, whether they appear in documents, prior testimony or declarations, and so do documents at odds with the expected testimony. The litigation-legal plugin in Anthropic's claude-for-legal repository has Claude collect both kinds under the impeachment topic of its `deposition-prep` skill.